**Q: I like the landing page I've got in Claude Design, but I'm itching to try something totally different. How do I do that without wrecking what's there?**

Ask in the chat before you change course. Tell Claude: "Save what we have and try a completely different approach."

Claude saves the project as it currently stands and confirms where it's saved. You can then explore the new direction and easily refer back to the earlier iteration in the conversation.

Making that request is worth the moment it takes, because Claude Design doesn't have version history yet.